Admin API key replacement on Claude Platform has three steps, and their order is the same for a Console Admin API key (for a Claude Console organization) and an Enterprise Admin API key (for a Claude Enterprise organization). First, create a new key. Second, switch your program to the new key and check that its calls succeed. Third, delete the old key.